**Verifying that `ant` is set up for Anthropic-managed Google Cloud**

Seeing `Google Cloud` as the active credential is the sign that the `ant` CLI is configured for Claude Models on Google Cloud (Anthropic managed). The check matters because settings like `ANTHROPIC_API_KEY` or `--profile` outrank the Google Cloud ones. Once those are cleared and the project and workspace ID are set, on `ant` 1.43.0 or later, the command to run is `ant auth status`.

```bash
unset ANTHROPIC_API_KEY
ant auth status   # expect Google Cloud as the active credential
```